`recommendation` is an enum-or-null field on the intake form of the claude-for-manufacturing plugin. Its values are `bid`, `no_bid` and, from contract version 7, `partial`, which means some lines are bid and some are not. It is the roll-up of each line's `line_recommendation`, and the contract says it is never a decision. Setting it makes two more fields required: `recommendation_reasoning`, a list of strings, and `constraint_violations`, whose entries each give the constraint, requested value, plant capability, source and `is_hard_disqualifier`.